Claude's skill and plugin security scanning, announced in beta for Enterprise plans on August 6, 2026, looks for malicious content in third-party skills and plugins. The check happens automatically when someone uploads or edits a skill or plugin, before it can run in the organization. Anthropic frames the scan as a partial safeguard, writing: "It's one layer of protection, so still install only from sources you trust."